**Q: Am I right that the financial table takes a back seat on the S&P Global plugin's sales tear sheet?**

Yes. The formatting notes for the Sales/BD template of the S&P Global tear-sheet skill give the Financial Snapshot, a single compact table of scale, direction and one profitability signal, secondary prominence. It is to be visually compact, small and clean. A much larger share of the page goes to two narrative sections: Company Overview, the plain-language description of the prospect, and Strategic Priorities, which covers what its leadership is focused on. Together those two should take about 40-50% of the page.